**Do extra, non-spec keywords in my schemas matter?**

*I'm new to strict tool use. I copied some schemas from a teammate's Claude Sonnet 5.5 project, and a few fields have keywords I can't find in the JSON Schema spec. I assumed Claude would skip over them.*

On Claude Sonnet 5.6 they matter. With structured outputs or strict tool use, this model returns a 400 error for most keywords that aren't part of JSON Schema. `nullable` is a typical example. Your teammate's project working is no guarantee, because Claude Sonnet 5.5 can accept keywords that Claude Sonnet 5.6 rejects. Go through each schema and remove the nonstandard keywords, or replace them with standard JSON Schema, before sending it to Claude Sonnet 5.6.